A Claude Code subagent does not have to wait for the main conversation's window before it compacts automatically. Since the October 9, 2026 release, version 2.1.296, a subagent can be made to auto-compact sooner. The field that does this is `autoCompactWindow`, and it can be written either in the subagent's frontmatter or in an `--agents` definition.